Where a bad constraint surfaces depends on what is wrong with it. For a Java class used with Claude structured outputs, an unsupported keyword is caught on your side, before any request is sent. A supported keyword holding an unsupported value, such as a `"format"` outside the supported list, may only show up as a remote error from the API. The difference comes from local validation in the Claude Java SDK, which checks constraint keywords and leaves constraint values unchecked.